# Artifact metadata in the Claude API compliance endpoints

Among the compliance endpoints of the Claude API is one named "Get artifact metadata". It describes a single version of an artifact and is called as `GET /v1/compliance/apps/artifacts/{artifact_version_id}`. The reply is a record about the version, and the artifact's content body is not part of it. A caller that needs the text itself fetches it from the sibling `/content` endpoint.

A successful call returns status 200 and a JSON object with eight fields. In the sample below, the string fields other than the timestamp simply repeat their own names as placeholders:

```json
{
  "id": "id",
  "artifact_type": "artifact_type",
  "claude_chat_id": "claude_chat_id",
  "created_at": "2019-12-27T18:11:19.117Z",
  "md5": "md5",
  "size_bytes": 0,
  "title": "title",
  "version_id": "version_id"
}
```

Three of these fields place the artifact in context. The string `claude_chat_id` names the chat that the artifact belongs to, which lets a caller trace a version back to its conversation. The field `created_at` is a timestamp in date-time format, and it records when this particular version was created. Because the endpoint is addressed by version, the timestamp should be read as a property of the version that was requested. The field `title` holds the artifact's title and may be null, so an untitled result is a valid response.

The other five fields, `id`, `version_id`, `artifact_type`, `md5` and `size_bytes`, identify the artifact and its version, give its type, and summarize its content as a hash and a byte count. None of the eight carries the text.